Longer working hours are not what makes engineers more productive, according to one view voiced in a conversation about AI coding at Spotify. The gains come instead from investing in infrastructure and steadily improving it, with automated quality practices serving as a case in point. This position belongs to Boris Cherny of Anthropic, the creator of Claude Code, who stated it while speaking with Niklas Gustavsson in the "Office Hours with Boris Cherny" series.